`https://mcp.amplitude.com/mcp` is the MCP server that Claude Tag's Amplitude connector uses on the sign-in route. It is Amplitude's hosted server for the US data center. In the connect form, the **Sign in to Amplitude as Claude** option displays this address as the server that the sign-in grants access to. The form also sets the connector's allowed host to that server, so the admin doesn't need to enter the host.